A user can get rid of a desktop app made from a Claude artifact and still keep the artifact itself. Removal clears the permissions granted to the app, deletes its shortcuts on Windows, and sends it to the Trash on macOS, while Start, taskbar, and Dock pins need separate cleanup. Claude usually suggests removal upon opening an app whose artifact has been taken down, deleted, or unshared. For apps from the beta Install as app feature, the command is in Claude Desktop under File > Apps: choose the app, then "Uninstall."